Resumable Messages (beta, Claude API) holds most of a request constant across a resumed turn. Beyond the appended blocks and the resumption token, each resuming request keeps the same beta headers, user profile and complete blocks, along with every field that isn't listed as changeable. Exceptions exist for the latest `container` ID and for the changes documented for using Resumable Messages with other features and with refusals and fallback.